**Can I halt the retention purge by disabling risk detection?**

*I set `risk_detection.retention_age` too low on our self-hosted Claude Managed Agents server and applied it ten minutes ago. If I turn risk detection off now, the cleanup stops, right?*

No. Deletion of reviews and past checks starts about a minute after you apply a `risk_detection.retention_age` change, so on your server it has already begun. Turning off risk detection does not interrupt it, and the deletion continues regardless. It also can't be undone, so the reviews and past checks that it removes won't come back. In future, settle on the value before you apply the change. A server with no value for this setting deletes nothing.